**Q: Prefill continuation, Python SDK. What does the second call look like?**

Resend the original user prompt unchanged, then add the truncated output as the last message with the `assistant` role. This is the pattern from the May 8, 2024 Claude Cookbook notebook on sampling past max tokens:

```python
import anthropic

client = anthropic.Anthropic()
MODEL_NAME = "claude-haiku-4-5"
prompt = "Please write five stories. Each should be at least 1000 words."

message = client.messages.create(
    model=MODEL_NAME,
    max_tokens=4096,
    messages=[{"role": "user", "content": prompt}],
)

message2 = client.messages.create(
    model=MODEL_NAME,
    max_tokens=4096,
    messages=[
        {"role": "user", "content": prompt},
        {"role": "assistant", "content": message.content[0].text},
    ],
)
print(message2.content[0].text)
```

Keep `MODEL_NAME` set to `"claude-haiku-4-5"`, the legacy Claude Haiku 4.5. The second call fails with a 400 on current models, namely Claude Opus 5.5, Claude Sonnet 5.5, Claude Fable 5.1 and Claude Haiku 5.5.